Work that runs on a schedule can look just like a person's own session in the Claude Enterprise Compliance API's remote session list. The record names a user in `user`, leaves `agent_id` and `started_by_user` as `null`, shows `cowork_remote` as its product surface, and turns up under a `user_ids[]` filter for that user. The reason is that the session takes its owner from the task behind it. This pattern describes the cloud runs of a Cowork scheduled task that the user created in Cowork.